**`workflow_run.phase_started` and `workflow_run.phase_ended` fields**

These two Claude Managed Agents (beta) events mark a phase, a named stage of a workflow run, which is the execution of an agent-written multi-agent program. Both include `workflow_run_phase_id`. Neither includes the phase's name, so look it up by that ID in the `phases` list of `workflow_run.created`. The end event also has `phase_started_id`, the `id` of the start event that it closes. Use that value to match a phase's end to its start.